A coding agent might read many files itself when you wanted that work delegated to subagents, the helper agents that take on pieces of a task. The prompt can draw the line:

```text
Do not spawn a subagent for work you can complete directly in a single response (e.g. refactoring a function you can already see).

Spawn multiple subagents in the same turn when fanning out across items or reading multiple files.
```

Explicit guidance like this simple example steers Claude Opus 4.8, whose default tendency is toward fewer subagents.